Nowhere in this snippet from a school-cafeteria menu app is a version mentioned, so its author concluded that the call is simply unversioned:

```csharp
using Anthropic;
using Anthropic.Models.Messages;

AnthropicClient client = new();

MessageCreateParams parameters = new()
{
    MaxTokens = 1024,
    Messages = [new UserMessageParam { Content = "Describe Tuesday's lentil soup for kids" }],
    Model = Model.ClaudeOpus5_6,
};

var message = await client.Messages.Create(parameters);
```

That conclusion is wrong. No call to the Claude API goes without an API version, which identifies the revision of the API in use, and calls made through the Anthropic C# SDK are included. The code stays silent because the SDK settles the matter: its requests use the API version that was current when its major version came out. To know what the menu app uses, its author checks the major number of the `Anthropic` package. On 13.0.0, this request would use `2026-10-21`.